`assume_role` on an Amazon Bedrock upstream changes which credentials Claude apps gateway uses for all of that upstream's calls. With it set (Claude Code v2.1.281 or later on the gateway), every Bedrock call is signed with the assumed role's credentials, including the free `CountTokens` call that the gateway makes for spend metering. The gateway's own principal, its ECS task role or EKS IRSA role, then needs a Bedrock policy only if some upstream has no `assume_role`.